**Which settings did an agent proxy profile update include?**

After someone edits a Claude Code agent proxy profile, an administrator may want to know which configuration fields the edit covered, for example the display name or the GitHub installation permissions. Querying `GET /v1/compliance/activities` in the Compliance API surfaces the edit as an activity of type `ccr_agent_proxy_profile_updated`. Field names from the edit, like `"github_installation_permissions"` and `"display_name"`, are listed there in a string array called `updated_fields`. Because that array is optional, code that reads the feed should allow for it to be absent.